A junior developer at a travel agency, Luca, sent a bundle of itinerary prompts to Claude in a single submission. The call returned, but he found no answers in the response and wonders whether something broke.

What he is seeing matches how the Message Batches API works: it processes Messages requests asynchronously, so the answers are collected after processing finishes. The field to watch is the batch's `processing_status`. In the Claude Cookbook's batch processing example (October 8, 2024), which uses the Python SDK's `client.beta.messages.batches` calls, a newly created batch had `processing_status` set to `in_progress`, and the creation step printed:

```
Status: in_progress
```

Once processing finished, the same batch's status changed to `ended`:

```
Status: ended
```

Luca should read `in_progress` as work still under way and wait for `ended`. The tutorial reads individual results only after it sees `processing_status == "ended"`.